`MCP_SDK_GENERATION=v1` and `MCP_PROTOCOL_NEGOTIATION=legacy` are the opt-outs for a default that Claude Code changed in version 2.1.274 on September 17, 2026. In that release, Bedrock, Vertex, Foundry and telemetry-disabled installs began using the v2 MCP (Model Context Protocol) client and MCP 2026-07-28 negotiation with direct HTTP servers by default. Other Claude Code installs already worked this way, so the change brought these four kinds of install in line with them.